A process engineer suspects that an oven temperature dip caused a coating defect. She has a sensor file and an inspection export, but she cannot confirm that their timestamps line up.

Step 4 of the `inspection-to-capa` chain in the Claude for Manufacturing plugin reads prior tickets, inspection data and production history together on one zone-aware timeline, and it verifies the clocks first. When the clocks cannot be aligned, step 4 refuses to correlate the sources. The skill therefore has Claude decline to link her temperature dip to the defect by timing.

The investigation does not stop entirely. Analysis that does not depend on time still runs, and the output says which is which, so she can tell the conclusions that survive from the time-based correlation that was refused.